**Am I right that I choose which pieces of the Zoom Video SDK UI Toolkit appear, like chat or screen sharing, through the config object?**

That's correct. The Zoom Video SDK UI Toolkit, Zoom's pre-built video chat interface, is made of feature components, and you toggle them on or off through the `featuresOptions` object in the config that you pass to `uitoolkit.joinSession`. Each key names a component. This example turns on the video layout, the audio controls, in-session chat and screen sharing:

```javascript
const config = {
  videoSDKJWT: "your-jwt-token",
  sessionName: "SessionA",
  userName: "UserA",
  sessionPasscode: "abc123",
  featuresOptions: {
    video: true,
    audio: true,
    chat: true,
    share: true,
  },
};
```